**Upgrading our OpenAI SDK test harness from Claude Sonnet 4.6 to `claude-opus-5-6`. Anything to change in the sampling settings?**

Remove both `temperature` and `top_p`. On Claude 4.7 and later models, and on Claude Mythos Preview, Claude's OpenAI SDK compatibility layer returns a 400 error when `temperature` is below 1. A `top_p` of anything but `0.99`, its default, produces a 400 error as well. `claude-opus-5-6` belongs to that group, so send the request with neither field. With `client` as an OpenAI Python client whose base URL is `https://api.anthropic.com/v1/`:

```python
response = client.chat.completions.create(
    model="claude-opus-5-6",
    messages=[{"role": "user", "content": "Summarize this release."}],
)
```

If your harness injects sampling defaults automatically, turn that off for these models.